Linked billing in Claude Platform OAuth (beta) runs a customer's requests in your organization, even though the customer pays for them. After you move a customer from their own API key to Linked billing, your rate limits and your data terms govern those requests. Four of the customer's arrangements don't apply: zero data retention, their business associate agreement (BAA), customer-managed encryption keys (CMEK), and their IP allowlist.